Dynamic filtering puts a code step between a web search and Claude's context window. The model writes and runs code over the search results and keeps only the relevant content, which lowers token use on search-heavy requests. Basic web search has no such step and loads every result, useful or not. Two requirements apply: the web search tool version must be `web_search_20260209` or later, and the model must be Claude 4.6 or later, or Claude Mythos Preview.